**Error: `tool_use ids were found without tool_result blocks immediately after`**

This Claude API request error concerns the pairing of `tool_use` blocks, which are Claude's tool calls, with `tool_result` blocks, which return the outputs. It has two causes: a `tool_result` is missing for some `tool_use` IDs, or `tool_result` is not the first content block in the user message. Fix it by returning one `tool_result` for every `tool_use` block in the assistant response and by putting those results before any text.